A personal access token for the Claude Security API may have been revoked even when the Compliance API shows no entry for it, because certain revocations go unrecorded, among them those made outside Claude Security. When a user's revocation of one of their tokens is logged, `GET /v1/compliance/activities` returns it with the token's tagged ID (such as "sctk_...") in `token_id`. The type of that activity is `claude_security_access_token_revoked`.